**Plain API key with an MCP tunnel: does key scope matter?**

It does, because a Messages API request to an MCP server behind an MCP tunnel (a research preview feature for reaching private servers) has to be made in the workspace where that tunnel was created. A Developer API key meets that rule in one of two ways. If the key is scoped to the tunnel's workspace, it works directly. If the key is scoped to the whole organization, add the `anthropic-workspace-id` header to the request and set it to the tunnel's workspace. A CLI sign-in token is accepted too, provided it was issued for that same workspace.